Suppose you want Claude Code to stop connecting to a Model Context Protocol (MCP) server but expect to use it again, so deleting its configuration isn't what you want. Open `/mcp` and toggle the server off. It stays visible in the panel with a disabled label. The setting is stored separately for each project in `~/.claude.json`, where it goes into either the `enabledMcpServers` list or the `disabledMcpServers` list.